Anthropic's crop tool recipe supplies a working definition of an image-cropping tool, the kind that returns a chosen image region cropped and enlarged. It is part of the Claude cookbook and lives at https://platform.claude.com/cookbook/multimodal-crop-tool. Such a tool helps Claude Fable 5.1 on complex visual inputs like dense charts, including in applications where running a container for image processing is too much overhead.